**Q: How did Caylent pick a model for Accelerate? Was every model on the market a candidate?**

Not every one. Caylent runs Accelerate, its agentic delivery system, inside customers' own AWS environments through Amazon Bedrock, so models unavailable on Bedrock were excluded from the start.

Caylent then tested frontier models and fine-tuned open-source models on security, enterprise suitability and task performance. In those tests, as described in Anthropic's case study, which names no model versions, Claude stood out on instruction-following, code generation across database dialects, and reasoning over the long contexts that migrations produce. The team explained its choice: "In production, inconsistent outputs are expensive, and Claude's reliability was the deciding factor."